An hourly report agent needs a break while its prompt is repaired, and the developer still wants to trigger test runs by hand. With Claude Managed Agents (beta) on Claude Models on Google Cloud (Anthropic managed), withdrawing Google Cloud access would leave the schedule in force. A pause fits this case, as it holds back scheduled runs and allows manual ones. If the report is retired for good, archiving the deployment closes the schedule permanently. Either way, a session already in progress keeps working and has to be sent `user.interrupt`.